A project manager sent a status update that promised an attachment and had none. He had Claude open in Outlook the whole time and wonders why no pop-up stopped him when he pressed the button.

Claude for Outlook does not step in at that moment. It does not use Smart Alerts, the Outlook feature behind warnings at send time, so it does not check, warn about, or hold a message or meeting invite when someone selects Send. A check happens only on request, and it has to come earlier. With the draft still unsent, the project manager asks Claude to review it, for example: "Review this draft before I send it." He reads the feedback, fixes what needs fixing, and then selects Send himself. The same routine applies to invites drafted in Outlook's appointment form.